**Q: My Python parser crashed looping over web search results from Claude. Status was 200, but `content` was a dict. Why?**

The search failed, and the Claude API reports web search tool failures, such as a rate limit, inside a 200 response. On an error, the `content` of the `web_search_tool_result` block is one error object instead of a list of result blocks:

```json
{
  "type": "web_search_tool_result",
  "tool_use_id": "srvtoolu_a93jad",
  "content": {
    "type": "web_search_tool_result_error",
    "error_code": "max_uses_exceeded"
  }
}
```

Check whether `content` is a list before iterating, and read `error_code` when it is an object. One case looks different: if an administrator has disabled web search for your organization, the Messages API request itself fails with a 400 `invalid_request_error`.